An aquarium-care helper opens every thread with a message describing the tank: volume, species, filter type. The developer has frozen the prompt and tool list for open threads but regenerates that first message whenever a fish is added.

Preserved thinking on the Claude API checks that the conversation before each replayed `thinking` block is unchanged (the prefix check). A running conversation therefore needs three things kept as last sent: `system`, `tools` and the opening message. Append the new fish later in the thread instead.

One exception exists: moving a file out of the opening message or out of `system`. That edit invalidates all earlier thinking, so delete the earlier `thinking` and `redacted_thinking` blocks once, between tool rounds, as a recorded strip. Safety changes and required deletions of secrets, injected text or personal data also still apply to running threads.